A classroom quiz generator's customer tokens all died after a premature workspace archive. The developer has halted refreshes and wants to know who must do what to restore service.

The product bills with Linked billing, a Claude API beta that lets customers pay for Claude usage through their own Claude organization. The archived workspace was the OAuth app's default workspace, where requests with customers' own access tokens run.

Start by choosing a new default workspace on the app's **Client authentication** tab in the Claude Console. It must be unarchived and have the operator service account, which bills linked customers, as a member. Then split the customers:

- **Had a refresh token:** link each one again, following the guide "Link a customer again". Don't refresh, since that ends the connection.
- **Had none:** have each approve again, repeating the original approval with their existing user profile and without unlinking.